Per-model scoping is a property of Claude's prompt cache: the cache belongs to the model in use. In a cost-reduction search, this means each model decision calls for running the caching health check again. The check confirms that breakpoints are set, that the cached prefix holds no dynamic content, and that `cache_read_input_tokens` is nonzero in responses.